**Slow checkouts in a huge monorepo**

At a logistics company, Kwame works in a monorepo with hundreds of packages, though his tasks touch only one app and a shared library. Each time Claude Code prepares an isolated copy for a subagent, he waits while the entire tree is written out.

The `worktree.sparsePaths` setting in Claude Code's `settings.json` narrows that. It uses git sparse-checkout so that the listed directories, plus root-level files, are what gets written to disk, which is faster in large monorepos. It applies to git worktrees made by the `--worktree` flag, the `EnterWorktree` tool, isolated subagents, and background sessions.

```json
{
  "worktree": {
    "sparsePaths": [".claude", "packages/my-app", "shared/utils"]
  }
}
```

Entries are directory paths relative to the repository root. Keeping `.claude` in the list brings along the repository's `.claude/settings.json` and `.claude/rules/`. When the key is unset, each worktree checks out the whole tree.